**Q: Don't I have to set `alwaysThinkingEnabled` to `true` to get extended thinking in Claude Code?**

No. Extended thinking is already on by default for models that support it, so `true` changes nothing. The value that does something is `false`, which turns extended thinking off for every session:

```json
{
  "alwaysThinkingEnabled": false
}
```

The key can go in any Claude Code settings file (user, project, local or managed), though most people change it through `/config`. On models that always think, such as Opus 5.5, Sonnet 5.5, Haiku 5.5 and the Fable models, `false` has no effect. On third-party providers Claude Code omits the `thinking` parameter instead, so adaptive-reasoning models may still think.